"One switch for the whole account would cover every newspaper we serve," argues a developer at a headline-testing company that calls Claude through Amazon Bedrock. He would rather not configure thirty publishers one at a time.

For an Enterprise Frontier Safeguards (EFS) platform, a company offering EFS to its own end customers, that shortcut is the wrong setup. Enabling EFS for the entire AWS account, or for the AWS Organization, has two effects. It defeats the isolation that keeps each end customer separate. It can also make requests that don't name a linked project (a Bedrock project linked to an end customer's user profile) fail with a 400 error.

EFS belongs only on the projects of eligible end customers. Each publisher is isolated in its own Bedrock project, and the company attests to each publisher's eligibility separately.